The Claude for M365 Office add-ins (Claude for Excel, PowerPoint, Word, and Outlook) have two network allowlists, and the required domains differ between them. The Anthropic API allowlist, labeled 1P, is for organizations that sign in with Claude accounts and send inference to `api.anthropic.com`. The third-party platform allowlist, labeled 3P, is for organizations that sign in with Microsoft Entra ID and send inference to an LLM gateway, Amazon Bedrock, Google Cloud Vertex AI, or Microsoft Foundry.